**Code review: a pager for the Compliance API Activity Feed**

The submitted pseudocode copies activities from the feed into local storage:

```text
cursor = stored_cursor
loop:
  page = GET /v1/compliance/activities?after_id={cursor}&limit=10000
  cursor = page.last_id
  persist(cursor)
  store(page.data)
  if length(page.data) < limit: break
```

**The limit is out of range.** The `limit` parameter tops out at 5,000, with a default of 100. Choose a value within that range.

**The first run has no cursor.** A backfill, meaning a pass through progressively older activities, should omit `after_id` when nothing is stored yet, which starts from the beginning of the newest-first results.

**The exit test is wrong.** A short page does not mark the end, since fewer than `limit` activities can arrive with `has_more` set to `true`. Break only when `has_more` is `false`.

**The cursor is saved too soon.** If the process dies between `persist` and `store`, the next run skips a page. Advance only after the page is stored, and persist the final `last_id` once every page it covers is saved.

A corrected version:

```text
cursor = stored_cursor
loop:
  if cursor is not null:
    page = GET /v1/compliance/activities?after_id={cursor}&limit=100
  else:
    page = GET /v1/compliance/activities?limit=100
  store(page.data)
  if page.last_id is not null:
    cursor = page.last_id
  if not page.has_more: break
persist(cursor)
```

Retry handling can stay simple. A 5xx response, timeout, or network error leaves the position unchanged, and a cursor from a successfully returned page remains valid, so repeat the same request with the same cursor. If backward paging with `first_id` as `before_id` is added later, never send it together with `after_id`, because each request may set only one of them.